Accepting the defaults when setting up Claude Sonnet 5.6 on Microsoft Foundry may leave an application without a feature it needs, or may not be possible at all for a given Azure subscription. Both constraints come from the default hosting option, **Hosted on Azure**. Hosting also settles the location where the deployment's prompts get processed. To deploy Claude Sonnet 5.6 and pick the hosting option on Microsoft Foundry, use **Custom settings**.